**My company gives us Claude Code through a Claude apps gateway, and my spend limit is too low for this project. Can I ask for more without leaving the terminal?**

Type this command in your Claude Code terminal session:

```
/usage-credits
```

Claude Code 2.1.361, dated January 6, 2027, added `/usage-credits` in the terminal as a way to ask a Claude apps gateway admin for a higher spend limit. The command is a request to the admin, so don't read it as a switch that lets you raise the limit on your own. It applies to setups that use the Claude apps gateway. Running `claude --version` shows whether your installed version is 2.1.361 or an earlier one that predates this addition.